An investigational pharmacist needed to find how a study drug is stored, labeled and prepared in a protocol built on FDA-Clinical-Protocol-Template.md, from the clinical-trial-protocol skill in Anthropic's anthropics/healthcare repository. All of it sits in Section 6, Study Intervention, where "study intervention" means the drug, biologic or device.

Her topics are under 6.2 Preparation/Handling/Storage/Accountability: 6.2.1 Acquisition and accountability, 6.2.2 Formulation, Appearance, Packaging, and Labeling, 6.2.3 Product Storage and Stability, and 6.2.4 Preparation.

Before it comes 6.1 Study Intervention(s) Administration, split into 6.1.1 Study Intervention Description and 6.1.2 Dosing and Administration. After it come 6.3 Measures to Minimize Bias: Randomization and Blinding, 6.4 Study Intervention Compliance, and 6.5 Concomitant Therapy, which includes 6.5.1 Rescue Medicine.